A team building a hotel concierge assistant is moving its setup from the Claude API to Claude Platform on AWS. Their Anthropic Terraform provider block has always identified the organization, and they need to know what identifies the target on the new platform.

On Claude Platform on AWS, and equally on Claude Models on Google Cloud (Anthropic managed), the provider block's `workspace_id` takes the place of `organization_id`. It names the workspace that the provider acts in. That workspace has to exist before anyone runs `terraform plan`, so the team creates it first and then puts its ID in the block.

One engineer hopes that naming the concierge workspace will also fence their credentials in. It won't. On these two platforms, the cloud's IAM determines what the cloud credentials can reach, and `workspace_id` does not. Any limits on access belong in IAM.